**Glossary: caching and token terms in the Claude Java SDK**

The request types below live in `com.anthropic.models.messages` and belong to the non-beta `client.messages()` path of the Claude API.

**`CacheControlEphemeral`.** The object that carries cache control for prompt caching. You create it with a builder and attach it to whatever should carry the marker.

**TTL (time to live).** An optional setting on that builder. The SDK has two constants for it, `CacheControlEphemeral.Ttl.TTL_5M` and `CacheControlEphemeral.Ttl.TTL_1H`, and the `.ttl(...)` call may be left out entirely.

```java
CacheControlEphemeral marker = CacheControlEphemeral.builder()
    .ttl(CacheControlEphemeral.Ttl.TTL_5M)
    .build();
```

**Tool-level cache control.** A tool definition takes the marker through `Tool.builder().cacheControl(...)`, so system text blocks are not the only place where it can go.

**Top-level cache control.** The request builder, `MessageCreateParams.Builder`, has its own `.cacheControl(CacheControlEphemeral)` method.

**Usage.** The object returned by `response.usage()`. It is where you verify cache hits once a request has been sent, by reading `cacheCreationInputTokens()` and `cacheReadInputTokens()`.

**Token counting.** A separate call that reports how many input tokens a request contains. Its parameter type is `MessageCountTokensParams`, which names the model and holds the messages. Calling `.inputTokens()` on the result yields a `long`.

```java
long tokens = client.messages().countTokens(
    MessageCountTokensParams.builder()
        .model("claude-opus-5-6")
        .addUserMessage("Hello")
        .build()
).inputTokens();
```

The last two entries answer different questions. `countTokens(...)` is the call for sizing input, while the two cache methods on `usage()` show whether caching took effect on a request that actually ran.